Astronomer Data Agents, a Claude plugin built as a data engineering toolkit for Apache Airflow and Astronomer, also integrates with dbt. Its marketplace listing says that the integration works via Cosmos and that it serves analytics engineering workflows. The dbt link is listed in addition to the plugin's Airflow capabilities, such as pipeline authoring, failure diagnosis and lineage tracing.